`/vsql-extension-builder` is the command that starts the extension builder for VillageSQL (MySQL with extensions). A user first installs the VillageSQL Skills plugin from the Claude marketplace and then invokes the skill with a description of the extension, for example:

```
/vsql-extension-builder Build a JSON path query extension for MySQL
```

The workflow begins automatically at Phase 0, in which the user describes the extension and confirms the environment.